A freelancer building a front-desk assistant for a yoga studio, using Claude on Vertex AI, needs the clock time for some questions and a spelled-out date for others. He was about to write a separate Python function for each style.

One tool function, a Python function that Claude can call for additional data, covers them all through a format string:

```python
from datetime import datetime

def get_current_datetime(date_format="%Y-%m-%d %H:%M:%S"):
    if not date_format:
        raise ValueError("date_format cannot be empty")
    return datetime.now().strftime(date_format)

get_current_datetime("%H:%M")  # Returns "14:30"
get_current_datetime("%B %d, %Y")  # Returns "March 15, 2024"
```

With the default format string, `"%Y-%m-%d %H:%M:%S"`, the output looks like "2024-03-15 14:30:45". Passing `"%H:%M"` gives just the time, like "14:30". Passing `"%B %d, %Y"` gives a date like "March 15, 2024". These values are sample outputs, since the function formats the moment at which it runs.